# Code review: a helper script proposed for SSH Code sessions

A team using Claude Desktop on 3P with Claude Models on Google Cloud (Anthropic managed) submitted this helper script, an executable that prints a Google access token for the app. The team's users run Code sessions over SSH.

```bash
#!/bin/bash
exec gcloud auth application-default print-access-token
```

**Finding.** The script prints a token for the user who signed in with the gcloud CLI, and that token carries all of the user's Google Cloud permissions. Unless a launcher starts the session, Claude Desktop passes the helper script's token to the SSH host, as it does with the token of in-app Google sign-in with default scopes. The SSH user or a root user can get it there. Don't use this script for these users.

**Fix 1: change the identity.** Have the script return a token for an identity whose only role is `roles/claude.user`, such as a dedicated service account. Claude Desktop uses that identity for sessions on the device as well, and it can still read and change resources in every workspace in the project.

**Fix 2: use a launcher on the host.** Claude Desktop then passes no credential. Place a credentials file for a `roles/claude.user`-only identity on the host, and have the launcher set `GOOGLE_APPLICATION_CREDENTIALS` to that file's path. Commands, hooks, and local MCP servers on the host may be able to use the file. Because a service account key is a long-lived secret, it belongs only on trusted hosts and should be readable only by the SSH user.

**Either way.** Keep `sshHostAllowlist` limited to hosts that you trust. On devices with Claude Desktop earlier than 20.12914.0, these two routes, a launcher on the host or a helper script on the user's device, are the only ones that work for SSH sessions.